**Q: Every night we'd send Claude Mythos 5.2 about 5 million tokens and get 1 million back. What's that run cost, and which other rates should I know?**

At base rates the run costs $80. Claude Mythos 5.2 charges $8 per million tokens (MTok) of input and $40 per MTok of output, so you pay $40 for the input and $40 for the output. Sent through the Batch API, which takes 50% off both input and output, the same run costs $40.

Prompt caching has three further rates per MTok: $10 for a 5-minute cache write, $16 for a 1-hour cache write and $0.20 for a cache read. Writes cost more than regular input, while reads cost far less. The model is limited to organizations verified through Anthropic's verification programs.